**Finding out what a role grants in a Claude Enterprise organization**

An administrator who wants to see everything a particular role allows can ask the Claude API directly. The role's ID goes between `rbac_roles/` and `/permissions` in the path, and the request is a GET:

```
GET https://api.anthropic.com/v1/organizations/rbac_roles/$RBAC_ROLE_ID/permissions
```

This operation is named List RBAC Role Permissions, where RBAC means role-based access control. Only Claude Enterprise organizations can use it, because the whole RBAC Roles API is limited to them.